`final_response` is the value that `chat_with_claude` returns in the Claude Cookbook Wolfram Alpha recipe (Anthropic Python SDK, April 3, 2024). It starts as `None` and takes the `text` of the first content block whose `type` is `"text"`. When Claude's initial message ends with a stop reason other than `tool_use`, no second API call happens and that initial message is the one scanned.

```python
if message.stop_reason == "tool_use":
    ...  # run the tool and make a second call that sets response
else:
    response = message

final_response = None
for block in response.content:
    if block.type == "text":
        final_response = block.text
        break
```